Evidence that a workspace's Sealed Safety Data is reaching your own Amazon S3 bucket under Enterprise Frontier Safeguards (beta) comes from new objects under `slab/` or `safeguards-data/slab/`, provided no other workspace already sends data there. The Claude Console's status label can run ahead of the actual change. A bucket that has received nothing yet may already be listed in **Storage destinations** as **Active**.